A custom report-building tool that runs for a long time would ordinarily leave Claude idle until it returns. The Claude API offers another arrangement: the application replies to the call immediately, the tool carries on running, and Claude keeps working on the task in the meantime. This arrangement is called async tools, and it is meant for custom tools that are slow.